**Q: A colleague told me that if I upload a grant draft on the Claude Team plan for scientists, it won't be used to train Claude. True?**

Your colleague's claim matches Anthropic's stated policy. Anthropic says that on the Claude Team plan for scientists, Claude does not train on users' conversations, uploaded files, or research data. It names grant drafts specifically, along with unpublished findings and proprietary datasets, as material that stays private. Separately from training, there is the matter of how long data is kept: admins on the plan can configure data retention policies for their team.